**Questions and answers: sandboxes and MCP in Claude Managed Agents**

*What happens when a tool returns a very large result?*
Claude Managed Agents spills it to a file in the sandbox, the environment where the agent's tools execute. This applies automatically to `agent_toolset` and MCP tool outputs over 100k characters, or about 25k tokens.

*Does the model lose the rest of the output?*
No. The model gets a truncated preview together with the file path, and it can read the full content from that file. A 300k-character result from an MCP tool crosses the threshold and becomes a file plus a preview. A 40k-character result stays under it.

*Must tools run on Anthropic's infrastructure?*
Since May 19, 2026 there is another option. Self-hosted sandboxes let Managed Agents tool execution happen outside Anthropic's infrastructure.

*Are self-hosted sandboxes offered on Claude Platform on AWS?*
Yes, as of May 29, 2026. Managed Agents webhooks and multiagent orchestration reached Claude Platform on AWS on the same date.

*Which permissions came with that AWS release?*
It introduced new IAM actions along with the `AnthropicSelfHostedEnvironmentAccess` managed policy.

*How do I reach an MCP server that lives in my private network?*
MCP tunnels exist for this purpose: they connect you to MCP servers inside your private network. The feature was released on May 19, 2026, the same day as self-hosted sandboxes, and it shipped as a research preview.